**Q: I keep refreshing the Verification Portal after accepting the Enterprise Frontier Safeguards terms. What am I supposed to be looking for?**

Look in the Claude Console instead. On Claude Platform, the signal is on the Console's **Programs** page at platform.claude.com/settings/programs. Once that page shows **Configure**, your company has access under the terms that cover Enterprise Frontier Safeguards (EFS, in beta) and Enterprise Data Controls.

Should **Configure** not appear, the EFS setup guide lists cases to check at the end of its "Accept the terms" section. Having access isn't the end of setup for EFS users, who go on to add cloud resources. EFS isn't on until a workspace is set up.